Out of habit from chat apps, Sofia reaches for Shift and Enter whenever she wants a line break. She is a front-end developer starting with Claude Code, she uses Ghostty on her laptop and Windows Terminal on her desktop, and she would like to keep the habit.

In Claude Code, `Shift+Enter` works natively for multiline input in iTerm2, WezTerm, Ghostty, Kitty, Warp, and Windows Terminal 1.25 or later. Her laptop is covered as it stands. For the desktop, she should confirm that Windows Terminal is at version 1.25 or newer, because native support starts there.

If she ends up in a terminal that isn't on that list, two other methods are available: `\` followed by `Enter` works in all terminals, and `Ctrl+J` works in any terminal without configuration.